Students at a university IT desk triage password resets, Wi-Fi complaints and printer jams, and a staff developer wants Claude to take over the sorting. He has two gaps: a place to begin building and evaluating the workflow, and more worked code than his own short draft.

For the first gap, the Claude Console at https://platform.claude.com/dashboard is where a ticket routing workflow can be built and evaluated. For the second, the classification recipe at https://platform.claude.com/cookbook/capabilities-classification-guide offers more example code and detailed guidance on evals, the tests that measure how well a classifier performs.

The recipe also outlines in detail how to retrieve the most relevant examples for a ticket from a vector database by similarity search. That approach suits highly variable requests, where enough examples are hard to fit in one prompt, and it has been shown to raise accuracy from 71 percent to 93 percent.